**If an admin key downloads a plugin from a member's personal marketplace through the Plugins API, is that always logged? And is the download blocked when logging can't happen?**

Neither. The Compliance API activity feed can record such a download as a `claude_plugin_archive_accessed` event, which identifies the key, the plugin, the version and the member. That happens only while activity events are captured for the plugin's organization, and even then a record is not guaranteed. Delivery doesn't depend on logging: the Download Plugin Version Archive endpoint (`GET /v1/organizations/plugins/{plugin_id}/versions/{version}/content`, available to Claude Enterprise organizations) serves the files whether or not the download is recorded. A missing event therefore doesn't prove that no download took place.